**What date goes on the calendar for an MCP tunnel CA swap?**

*Two Claude Enterprise MCP tunnels, two reminders to set. On one, setup generated the CA. On the other, we handed over our own CA plus its key. Same deadline logic?*

No, the two tunnels get different dates. Where setup created the certificate authority (CA), the replacement has to be finished before that CA's expiry date. Where you supplied a CA and its key, it has to be finished more than 90 days before expiry, so count back from the expiry date and leave margin beyond the 90 days.

Both deadlines are for completing the replacement, not for starting it. The plain expiry-date deadline also covers a tunnel where you supplied a server certificate. In every case, requests fail once the CA expires.